A homebrewing companion app shows a list of past edits to its agent's notes on a stout recipe. Users now want to tap a row and read the recipe exactly as it stood at that moment, so the developer needs the whole text behind one entry.

On Claude Managed Agents those rows are memory versions, immutable snapshots of changes in a memory store, each with an ID starting `memver_`. GetMemoryVersion fetches one by ID and returns the fields that ListMemoryVersions gives, plus the full `content`:

```http
GET /v1/memory_stores/{memory_store_id}/memory_versions/{version_id}
anthropic-version: 2026-10-21
anthropic-beta: agent-memory-2026-07-22
x-api-key: <key>
```

One exception applies: a redacted version has had its `content` cleared, so there is no text to show. The call is in beta and fails with a 400 if `managed-agents-2026-04-01` accompanies the memory header.